**Session tags hold one value**

A session tag in the Claude Agent SDK for Python, set with `tag_session()` in v0.1.51 and later, is a single value and not a list. When a product needs more than one axis, such as a status plus a category, there are two options. One is to pack both into a string like `"review:urgent"` and parse it on read. The other is to keep the richer state in your own database, keyed on `session_id`.

```python
from claude_agent_sdk import tag_session

tag_session(session_id, "review:urgent", directory="/path/to/project")
```